Conciseness, as a success criterion for Claude's legal summarization, means condensing a document to its essential points without losing important details. It is assessed for each summary. Consistency becomes relevant when multiple documents are being summarized: the model should maintain the same structure and approach in every summary it writes. Both are criteria a team might use to assess how well Claude performs.